Before any question goes to a customer, the request should be tested against what the plant can build, and a hard disqualifier found in that manufacturability check halts the sequence on the spot. When the request passes, the follow-up questions are written as an email ready to send rather than as a checklist. Gaps and contradictions are tracked apart, in one register for things never stated and another for things stated two ways. Claude follows this order under the customer-inquiry-intake skill of Claude for Manufacturing.